Issuing a legal hold creates preservation obligations against which a company will be judged if spoliation is argued later, and the hold notice may itself be discoverable. For those reasons a drafted notice is meant to be reviewed, approved and issued by a licensed attorney. The legal-hold skill of Anthropic's litigation-legal plugin, in the claude-for-legal repository, directs Claude to say so in a note called the send gate. That note appears only on the chat preview and is removed before custodians receive the notice.